**`--load-concurrency` and `--load-rate` in MCP Inspector load testing**

`--load-concurrency <n>` sets the most calls that an MCP Inspector load test keeps in flight at once, and its default is `10`. `--load-rate <n>` controls pacing: at most that many calls start per second across all workers, spaced evenly. The rate is unlimited by default. Both flags require `--load`, the flag that load-tests a tool instead of calling it once.